**Session lifecycle counters on the Claude Code self-hosted runner**

`sessions_started_total`, `sessions_completed_total`, `sessions_failed_total` and `sessions_interrupted_total` are Prometheus counters exported by the runner, the process that executes Claude Code cloud sessions on your hosts in a self-hosted environment (public beta on Team and Enterprise plans). Together they classify each session by how it ended. Each session runs in its own child process. Spawning that child increments `sessions_started_total`, and its exit increments exactly one of the other three. Subtracting the sum of those three from the started count therefore gives the number of session children running right now.